**I'm charting progress across prompt versions of my Claude app. Rounds ran on a trimmed set of 40 cases, and the baseline ran on all 250. Can everything share one line?**

Keep them apart. The 40 top-ranked cases and the 250-case full set are different populations, so a score from one never belongs in a comparison with a score from the other. With a trimmed eval, every iteration round uses only the K retained cases, here 40, and those scores are compared only with other 40-case scores. The full set runs twice: once on the baseline, and once on the winning variant at the end as confirmation. That pair of full-set scores forms its own separate comparison.